**Shape of an error `tool_result` for the bash tool**

An error `tool_result` reports a failed bash tool call to Claude through the Claude API. It travels inside a message with the `user` role. The `tool_use_id` identifies the `tool_use` block in which Claude asked for the command, `content` holds the error text, and `is_error` is `true`. This example covers a command that timed out:

```json
{
  "role": "user",
  "content": [
    {
      "type": "tool_result",
      "tool_use_id": "toolu_01A09q90qw90lq917835lq9",
      "content": "Error: command did not finish within 30 seconds",
      "is_error": true
    }
  ]
}
```